The product manager of a furniture-assembly help bot finds the results page too plain and asks for a dashboard. A developer offers to overwrite the page with a custom one.

Overwriting is the wrong move in a `/claude-api hillclimb` run, the claude-api skill's loop for improving an app against a fixed eval. The flow directory's `report.html` is never replaced by a custom view. This team uses the lite builder, `build-report-lite.mjs`, which shows a summary table and per-case rows, so a dashboard, a chart or an on-page diff goes beyond it. Any such addition is built as an extra page beside `report.html` in `.claude/hillclimb/<flow>/`, following the rules for pages beyond `report.html` in the report schema under the skill's `shared/evals/report/` folder. Extra pages are built on request, as here, and aren't offered unprompted. `report.html` itself continues to be regenerated each round.